`user_id` is the only path parameter of Remove User, the beta Claude API endpoint that removes a member from an organization. It is a string that holds the ID of the User to remove, and it fills the last segment of `DELETE /v1/organizations/users/{user_id}`. In a shell command, a variable can supply it:

```bash
curl https://api.anthropic.com/v1/organizations/users/$USER_ID \
    -X DELETE \
    -H 'anthropic-version: 2026-10-21' \
    -H "Authorization: Bearer $ANTHROPIC_API_KEY"
```